**Worked example: finishing Claude Platform 101 after a break**

A developer began the Claude Academy course Claude Platform 101, completed the first two parts ("What is the Claude Platform?" and "Teaching your agent") and then stopped. She now wants to know what remains if she continues in course order.

The course has five headings and then a quiz, so three headings are left: "Extending your agent", "Managed Agents" and "Building with Claude Code". Her remaining list looks like this:

1. "Extending your agent", four lessons: "Built-in tools", "Skills", "MCP" and "Context management".
2. "Managed Agents", two lessons: "What are managed agents?" followed by "Building your first managed agent".
3. "Building with Claude Code", the last lesson of the course, listed under a heading with the same name.
4. The Claude Platform 101 quiz, about 3 minutes long.
5. The completion badge, which comes after the quiz.

That makes seven lessons still ahead of her. She had wondered whether she skipped a quiz in the earlier parts, and she did not. Claude Platform 101 has a single quiz, and it is placed at the end, directly after "Building with Claude Code". Her next step is "Built-in tools", the first lesson under "Extending your agent".